Midway through a Claude Code session, a hobbyist game developer named Saoirse decides to try an add-on that a friend recommended. She types the shortest thing she can think of, `/install <plugin>`, and Claude Code answers `Unknown command: /install`.

That spelling doesn't exist in Claude Code. Installing a plugin from within a session goes through the `/plugin` command, with `install` as its subcommand, and the plugin name is joined by `@` to its marketplace, the catalog that Claude Code installs plugins from. At the same Claude Code prompt, she types:

```text
/plugin install <plugin>@<marketplace>
```

This form works at the Claude Code prompt and not at a shell prompt. From the shell, the counterpart is `claude plugin install <plugin>@<marketplace>`, which installs without starting a session.